**Three kinds of token waste in a Claude agent, and the feature for each**

An AI agent can spend tokens on three things that don't help Claude with the current step. The first is tool definitions, which describe what each tool does, and the feature that trims them is tool search. The second is tool results that were useful earlier but are now finished with, and these are handled by context editing, which is in beta. The third is tool results that Claude had no reason to read at all, and programmatic tool calling keeps those out. All three features shrink the requests that the agent sends to Claude.